Building a link to a session's trace in Claude Managed Agents requires knowing two things: the session's ID and which workspace the API key belongs to. In Python, the ID is `session.id` on the object from `client.beta.sessions.create`. For the workspace part, a key in the Default workspace uses the literal `default`, while a key from elsewhere needs its workspace ID swapped in. The address pattern is `https://platform.claude.com/workspaces/default/agents/sessions/{session.id}`.